`span.model_request_start` marks the beginning of a model request in a Claude Managed Agents (beta) turn, and on a normal turn it comes before the live-preview events `event_start` and `event_delta`. Timing relative to that beginning decides who gets previews. A stream connection that opens after the model request has started receives no deltas for that in-flight event, even with `event_deltas[]` set. The text reaches such a connection as the buffered `agent.message`, which is emitted once the model request finishes normally.